**Q: I'm new to the Anthropic Python SDK and assumed pictures need some special vision method. Which one do I call?**

Call `client.messages.create`, the Messages API method. The Claude Cookbook's vision notebook (published May 8, 2024) sends every image prompt through it with three arguments: `model`, `max_tokens=2048` and `messages`. The picture travels inside the `messages` list as an `image` content block, next to any `text` block with your question. When reading the reply, select text blocks by type instead of by position, because the response may lead with a thinking block.

```python
import base64
from anthropic import Anthropic

client = Anthropic()
MODEL_NAME = "claude-opus-5-5"

with open("table.png", "rb") as image_file:
    data = base64.b64encode(image_file.read()).decode("utf-8")

message_list = [
    {
        "role": "user",
        "content": [
            {"type": "image", "source": {"type": "base64", "media_type": "image/png", "data": data}},
            {"type": "text", "text": "What's the difference between these two numbers?"},
        ],
    }
]
response = client.messages.create(model=MODEL_NAME, max_tokens=2048, messages=message_list)
print("".join(block.text for block in response.content if block.type == "text"))
```